**We have an older integration of Claude's text editor tool. Can I just drop `max_characters` into it?**

Check the tool's `type` first. The `max_characters` parameter is compatible only with `text_editor_20250728` and later versions of the text editor tool, so an integration on an earlier version has to move up before using it. The parameter is optional, it sits in the tool definition within the `tools` array of a Messages API request, and it controls truncation when large files are viewed:

```python
{
    "type": "text_editor_20250728",
    "name": "str_replace_based_edit_tool",
    "max_characters": 10000,
}
```

Update your `view` handler too. The tool is client-side, so once you specify `max_characters`, your application is the one that truncates the file contents to that length before returning them to Claude.